**When the code has to choose the key itself**

A warehouse scheduling service receives its Claude API key at startup from the company's own configuration system. The key arrives as a Python string, and the developer needs the Managed Agents calls to run with that exact key.

The Anthropic Python SDK has a constructor argument for this, `api_key`:

```python
import anthropic

client = anthropic.Anthropic(api_key="your-api-key")
```

In the scheduling service, the value passed in would be the string loaded at startup. The explicit form is meant only for cases like this one, where a specific key must be injected. Otherwise the default is `anthropic.Anthropic()` with no arguments, which finds credentials in `ANTHROPIC_API_KEY`, `ANTHROPIC_AUTH_TOKEN` or an `ant auth login` profile. That default is preferred for local development, where hardcoding a key should be avoided.